Founders hoping to join Anthropic's startup program in mid-October 2026 would have found applications closed: an update on October 13, 2026 reported that the current cohort had filled and that no new applications were being taken for the moment. That notice came seven days after the October 6, 2026 announcement that expanded the program, which serves founders building companies on Claude and is called Claude Startups.